The error text `role 'system' is not supported on this model` comes back from the Claude API with HTTP status 400. It points to a combination of two things in the request: `messages` contains a `{"role": "system", ...}` entry, and the `model` value names a model without support for mid-conversation system messages. Those are operator instructions placed inside the message list after a conversation has started. The feature is gated by model, so such an entry needs a model that supports it.